**Getting more than the minimum from Claude Code**

Ask Claude Code for a settings page and the result may be just the layout. Claude can't see how much you were hoping for, so it leans toward a conservative reading and the smallest build that meets the request. The remedy is to state the scope you want, listing the extras:

```text
build the settings page from the mockup. be ambitious: empty and error states, the save flow wired up, keyboard navigation, not just the layout
```

The signal here is `be ambitious`, which concerns how much gets built and not how deeply Claude thinks.